**`owner.type` and the two access mechanisms for plugins**

`owner.type` on a plugin in the Claude Enterprise Plugins API tells you which mechanism controls access to it. The value `organization` means installation settings decide who can use the plugin, and the API can read, set and remove them. The value `user` means the plugin lives in one member's personal marketplace and shares decide access instead. Shares are read-only through the API: you can list them, but only the owning member changes them, in claude.ai.